**I'm a patent agent. I figured Claude for Legal would put me under the product counsel plugin. Is that where I belong?**

No, there's a separate one for you. In Claude for Legal, IP lawyers and patent agents install `ip-legal` and start with `/ip-legal:clearance`. The `product-legal` plugin is for product counsel, whose first command is `/product-legal:is-this-a-problem`. If colleagues in employment law or HR counsel ask the same question, their plugin is `employment-legal`, and they start with `/employment-legal:wage-hour-qa`. In Claude Code, your install command would be:

```
/plugin install ip-legal@claude-for-legal
```